Someone looking for AI-powered workflows for Webex meetings inside Claude can find a plugin built for that purpose in the Claude marketplace. The listing page offers an "Add to Claude" link and sits at the address claude.com/marketplace/plugins/webex-meetings. The plugin is named after what it handles: it is called Webex Meetings.